**As far as I know, `web_search` and `web_fetch` in Claude Managed Agents are just on/off switches. True?**

They offer more than `enabled`. In Claude Managed Agents (beta), each built-in tool can have an entry in the `configs` array of the `agent_toolset_20260401` toolset, identified by `name`. The `web_search` and `web_fetch` entries also accept three kinds of restriction: domain lists that control which sites the web tools can reach, a cap on fetched content, and a search location that localizes results. You can therefore keep both tools enabled and narrow them. One platform exception applies: on Amazon Bedrock, the web fetch and web search tools are not available, though an agent there can use AWS's Web Search Tool through Amazon Bedrock AgentCore Gateway.